**I'm designing my own video screens for an Android app, and I assumed the Zoom plugin's Android Video SDK skill was only about dropping in a fixed, ready-made interface. Have I got that right?**

No, its stated purpose is custom work. The `zoom-video-sdk-android` skill, part of the partner-built Zoom plugin in Anthropic's `knowledge-work-plugins` repository, has a description that says to use it "when building custom Android video experiences with full UI control, session tokens, raw media options, and event-driven participant state." Full UI control comes first in that list, so an app with its own video screens matches the use case. The other three items it names are tokens for the session, options for raw media, and participant state that is driven by events.